A logistics company's agent grinds through a long queue of delivery incident reports in one session, and its history swells as search results pile up. Caching and input trimming are already on, and the developer wants to know which way of shrinking the history lowers the bill.

Anthropic compared three context lifecycle levers on a long triage run with Claude Sonnet 5. The baseline, with prompt caching, image resizing and tool search, cost $1.09 USD a run. Each lever was added alone:

| Lever added | Cost change |
| --- | --- |
| The prune, which rewrites large search results | 39% less |
| Compaction | 32% less |
| Context editing, which cleared older tool uses | 4% more |

Anthropic's chart treats a change under 10% as no change, so context editing made no real difference here. The prune and compaction are the two for the logistics developer to try first.